**Helpers that opened in the wrong directory**

Zanele coordinates several Claude Code teammates in tmux panes while working on a monorepo. During a session the shell often moves into a package subfolder, and new teammates used to begin in whichever folder that happened to be. Her habit was to run `cd` back to the root before starting each one.

That habit is no longer needed. Claude Code 2.1.325 (November 13, 2026) changed tmux and iTerm2 teammates to start in the session's folder instead of where the shell last ran `cd`. The same change applied to new sessions started from the agents view opened with ←.

On 2.1.325 or later, Zanele can leave the shell deep in a package and still have a new teammate begin in the session's folder.